A newly hired lawyer at a young robotics company has no written policy on confidentiality agreements yet, and one needs screening today. She asks what standards apply when her company has set none.

When no playbook of non-disclosure agreement (NDA) criteria is configured, the triage-nda skill in the Legal plugin of Anthropic's knowledge-work-plugins repository tells Claude to proceed with reasonable market-standard defaults and to note clearly that defaults are being used.

Under them, obligations must be mutual unless the organization is only disclosing. A term of 2-3 years is standard, with up to 5 years for trade secrets. The NDA should contain no non-solicitation or non-compete provisions. It should have no residuals clause, or a narrowly scoped one if present. Governing law should be in a reasonable commercial jurisdiction. Standard carveouts are required too.

She can later supply her own criteria in local settings such as `legal.local.md`.